**Why are some artifacts missing from the list in our export?**

*Our Claude organization export lists artifacts, but several older ones aren't there. What does that list cover?*

The organization data export, available to Primary Owners of Team and Enterprise plans, lists artifacts with a link to each. Entries can also carry the title, description, type, dates, view counts, and how many people the artifact is shared with. Two groups are omitted: deleted artifacts and legacy artifacts, meaning those made in a chat before September 16, 2026. Your older items may fall in the legacy group. For those, look at the conversation itself, because the text of a legacy artifact is usually in its chat.